**Cache write and cache read rates for Claude models**

Cache writes in Claude prompt caching carry a premium that depends on the lifetime chosen: 25 percent above the base input token price for the 5-minute cache, and 2x the base price for the 1-hour cache. Cache reads, also called hits, cost a fraction of the base input price, using a multiplier set per model, so no one figure covers every model. Uncached content is billed as regular input. Breakpoints, the `cache_control` markers, are free, and pricing follows only how much content is cached and read.